Browsing `%USERPROFILE%\.local\bin` after Claude Code stopped launching, embedded systems engineer Yusuf finds no `claude.exe`. There is only an oddly named file beginning with `claude.exe.old.` and ending in a long number, and he nearly deletes it as clutter.

That file is the backup he needs. On Windows, a Claude Code update can fail twice in a row: first when moving the new version into place, then when putting the old one back. The folder is left with no `claude.exe` but keeps a backup named `claude.exe.old.` plus a numeric timestamp. Renaming the newest backup to `claude.exe` restores the program.

The backup isn't guaranteed on older versions. Before v2.1.281, Claude Code could remove it even while `claude.exe` was still absent. With no backup, the remedy is to reinstall from PowerShell:

```powershell
irm https://claude.ai/install.ps1 | iex
```